**First step for putting Claude in CI? An example would help.**

Begin with read-only judgment steps. Anthropic's AI-native SDLC playbook (August 2026) has the platform engineer use `claude -p`, which runs Claude Code non-interactively, in a pipeline job to triage a failed build, summarize a flaky test, or draft the changelog. The playbook's example step runs only when the build has failed. It asks Claude to read the build log, name the most likely cause, judge whether the failure is flaky or real, and write a three-line summary for the PR thread, and it appends the output to triage.md:

```yaml
- name: Triage failed build
  if: failure()
  run: >
    claude -p "Read the build log at out/build.log. Identify the most
    likely cause, say whether the failure looks flaky or real, and write a
    three-line summary for the PR thread." >> triage.md
```